Two events must happen before a customer who applied directly for Enterprise Frontier Safeguards (EFS) shows as `active`: Anthropic's approval, and the customer's acceptance of the EFS terms in the Verification Portal. A platform detects this through scheduled retrieval of the user profile, shown here with the Anthropic Python SDK:

```python
client = anthropic.Anthropic()

profile = client.user_profiles.retrieve(profile_id)

print(profile.programs)
```

Since the result might not reveal a declined application, the customer is the one to ask where it stands. The features to watch are `storage`, `cmek` and `human_review_exemption`.